**Q: I'm adding error handling around the call that adds service accounts to workspaces. Is there any endpoint-specific error code I should match on, and where in the response do I find it?**

There is one to match: `sandbox_egress_restricted`, which comes with HTTP status 403. The Claude API's Create Service Account Workspace Member endpoint, `POST /v1/organizations/workspaces/{workspace_id}/service_accounts`, gives this code as the value of `error.details.error_code` in the response body. On a 403, read that nested field and compare it with the string.

That code is not the only possible failure. Like any method, this endpoint can also return the general HTTP errors, so keep a fallback branch for them. Archived workspaces return 400, and archived service accounts cannot be added and are rejected.